The Claude Platform procedure for offering Enterprise Frontier Safeguards (EFS) to customers starts with four numbered steps:

1. Accept the EFS terms.
2. Check the organization's access in the Claude Console.
3. Connect the company's bucket.
4. Create the workspace that has EFS on.

This sequence applies to Claude Platform. A company that wants to offer EFS on Amazon Bedrock follows a different procedure written for Bedrock.